A plumber suspects that rival firms nearby are changing their offers, but he has no research tools and no time to browse their websites each week.

Step 3 of the marketing-monday skill, found in Anthropic's Small Business plugin, handles this as an inline competitor scan that needs no connector. It starts from the owner's saved watchlist of competitors. Since this is his first time, Claude asks him for three or four names and then saves them. The scan covers public material: each competitor's site and pricing pages, social and ad activity, job postings, and any press. When HubSpot is connected, the skill also adds HubSpot win-loss notes. Without HubSpot, the web research runs on its own.